A screenwriting tool offers to draft a full television season in a single response, and its developer needs more room than the usual output allowance gives. The drafts already run through the Message Batches API, which processes Messages requests asynchronously.

A batch request's `max_tokens` is capped at 128,000. Extended output, a beta feature, raises that cap to 300,000 when the developer sends the beta header `output-300k-2026-03-24`. The header alone isn't enough: the model must also have a batches ceiling in the output limits table. Claude Opus 5.5 (`claude-opus-5-5`) can be used with `max_tokens` set to 300,000.

Claude Opus 5.6 and Claude Sonnet 5.6 are exceptions. On those two models, a request for more than 128,000 output tokens fails even when the header is present. The error might not appear until the batch ends, so the developer confirms the model before submitting.